As a backup, a developer at an online bookstore saves whatever settings the API returns for a Slack channel before deleting Claude's data for it, expecting to rebuild from that copy if needed.

That copy is incomplete. Removing a channel with the Claude Tag API (beta, Claude Enterprise organizations only) can't be undone, and it also deletes configuration that the API doesn't show, such as the channel's list of plugins. The place to check the channel first is claude.ai.

Session transcripts need separate attention, since removal deletes the channel's Claude Tag sessions and their transcripts. Export any that must be kept before sending the delete request. Those transcripts name the channel by its agent ID, so that is the identifier to look for when picking out the right ones. The delete request itself takes the channel's `slch_` ID.